Rafael finished a migration that he had continued in Claude Desktop from a conversation saved on a Linux SSH host, using `/resume` on Amazon Bedrock. He wants his laptop to stop receiving that conversation, and he expects the company's scheduled cleanup to handle it.

The direct way is to delete the session in Claude Desktop. Deletion stops the copying and removes the copy from his device. The file on the host stays, and it keeps the turns that Claude Desktop added.

The scheduled cleanup may not do what he expects. Automatic deletion with `codeSessionRetentionDays` leaves both the resumed session and the device's copy in place. His administrator changes that by also setting `codeSessionRetentionIncludeSshAndWsl` to `true`. Without that second key, Rafael has to delete the session himself.